A postdoc inherits a reference model that a former labmate trained and saved. On her freshly installed laptop, she tries to map her own cells onto it and runs into trouble because her software release differs from the one he worked with. The scArches reference in the scvi-tools skill of Anthropic's bio-research plugin lists this as a version mismatch. scArches maps new query data onto a pre-trained reference model, and that model must have been trained with scvi-tools. The stated cause of the mismatch is using a different scvi-tools version, and the fix is to use the same version that was used to train the reference model.

She can see which version she has with the check from the reference's prerequisites:

```python
import scvi
print(f"scvi-tools version: {scvi.__version__}")
```

She then finds out which version her labmate trained with and switches to it before loading the model.